**Train improved, test didn't. Keep the change?**

*I'm new to this. My Claude app's eval is split into train and test cases. After my last edit train went up and test stayed flat. Nothing got worse, so I figured I'd keep it.*

Revert it. In eval hill-climbing, the train split holds the cases that the analyzer (the subagent studying failures) reads, and the test split is where the result is judged. A gain on train without a gain on test means the change overfit to the cases that were read. The number that counts at the end is the test-set delta against your starting point, and this edit didn't move it. Undo it and try a different angle next round.